**Q: I look after network policy, not the tunnel itself. The team is migrating our Claude Enterprise MCP tunnel off the research preview. Is there anything for me to do?**

Review your organization's IP allowlist before the migration starts. The allowlist applies to connect tokens, so any MCP tunnel install that uses a connect token needs an entry in it. This can be new work for you, because the older credential behaves differently: the allowlist doesn't limit where a research preview tunnel's token works. An install that has been running on a research preview token may therefore have no entry today. Ask the team which installs will use connect tokens and make sure that each one is covered.